`deleteRule` is the GraphQL mutation that the `tres-erp-rule-suggestions` skill, in the TRES Finance plugin for Claude Code, uses to remove existing ERP rules before new ones are applied. Claude first fetches the current rules with `erp { customRules }`, where each rule has an `identifier` field. It then makes one call for each rule to delete:

```graphql
mutation { deleteRule(identifier: "rule_id") { status } }
```

The skill requires confirming with the user before deleting.